Marcus, a help desk technician, usually cures stubborn Windows apps by removing them and installing them fresh. A colleague forwards a Claude Desktop screenshot titled "Claude's SSH sign-in helper isn't working on this computer", and the card itself suggests a reinstall.

On Windows, he shouldn't do it. Uninstalling or resetting the Claude Desktop MSIX package can delete data that is kept in the package. This holds even when the card says to reinstall, so Marcus also tells his colleague not to uninstall or reset it herself.

The card means that a helper program showing the OpenSSH client's prompts is missing or doesn't work. The safe route on Windows is to update Claude Desktop or deploy a newer version. If no newer version is available, the organization contacts its Anthropic representative.